**Quick one: what happens to people's conversations if I disable chat in Claude Desktop for our Claude for Government members?**

They can't open their existing chats. The setting is **Chat in Claude Desktop**, under **Product availability** on the admin portal's **Config** page. It is on by default and lets members chat with Claude for quick questions and drafting.

One exception applies. From November 10, 2026, members whose settings give them Cowork, the feature for longer tasks that Claude handles on its own, get the **Standard** home (Chat and Cowork combined) in Claude Desktop 4.29.0 or later. Turning Chat off has no effect for those members.